Four successive tweaks to a Claude-powered quiz generator have each been tested, and the teacher who commissioned it asks how far the current prompt has drifted from the original. Stitching the individual edits together by hand is slow.

The eval report in the claude-api skill can show a cumulative diff versus the baseline, provided each non-baseline variant directory (`v1`, `v2` and so on) holds a snapshot pair for every edited file. The pair is named `<name>.before.<ext>` and `<name>.<ext>`. For a round that edited a file called `quiz_prompt.txt`:

```text
v4/quiz_prompt.before.txt
v4/quiz_prompt.txt
```

A round that touched two files needs two pairs. Without the pairs, the report has no cumulative diff against `baseline`, and their absence triggers no error. They are separate from `change.patch`, the unified diff that feeds the diff view in the Harness Changes panel.